Revoke an unused certificate is the procedure to follow, together with an Owner, when nobody can account for a certificate authority (CA) listed on a Claude Enterprise MCP tunnel's page. It begins by ruling out a harmless explanation: an old CA that one of the tunnel's installs still serves. When that check doesn't explain the CA, there is a second procedure to carry out, the response to a compromised MCP tunnel. The Owner having revoked the CA doesn't excuse you from it.